"Send the task, then start listening" seemed a natural order to the developer of a real-estate listing generator in Go. In testing, though, the agent's earliest output was occasionally missing from the progress log that brokers watch.

The order has to be reversed. In Claude Managed Agents, a session's event stream carries only what occurs after it has been opened, so anything emitted between the send and the open never arrives on it. With the Anthropic Go SDK, call `client.Beta.Sessions.Events.StreamEvents` first and `client.Beta.Sessions.Events.Send` second:

```go
stream := client.Beta.Sessions.Events.StreamEvents(ctx, session.ID, anthropic.BetaSessionEventStreamParams{})
defer stream.Close()

if _, err := client.Beta.Sessions.Events.Send(ctx, session.ID, anthropic.BetaSessionEventSendParams{
    Events: []anthropic.BetaManagedAgentsEventParamsUnion{{
        OfUserMessage: &anthropic.BetaManagedAgentsUserMessageEventParams{
            Content: []anthropic.BetaManagedAgentsUserMessageEventParamsContentUnion{{
                OfText: &anthropic.BetaManagedAgentsTextBlockParam{Text: "Draft the listing"},
            }},
        },
    }},
}); err != nil {
    panic(err)
}
```

The read loop over `stream.Next()` follows these two calls.